**Q: If I `export` my Claude API key in one terminal, is it now set for good? And what's the exact variable name the tools look for?**

The variable is `ANTHROPIC_API_KEY`, and the export is not permanent. This command sets the key for the shell session that you type it in, and for that session only:

```bash
export ANTHROPIC_API_KEY="sk-ant-..."
```

Replace the placeholder with the key you created. Within that session, both the Claude SDK and Anthropic's `ant` CLI read the variable automatically. A new shell doesn't get the key from that command. Setting it for every new shell, or setting it on Windows, is a different procedure, covered under API keys in the CLI authentication options on platform.claude.com.